**Smaller first pushes from a stale clone on a Claude Code self-hosted runner**

Pushing a new branch for the first time from an out-of-date clone could upload the entire tree. With git push negotiation turned on, just the new commits are sent. Claude Code 2.1.257, dated September 1, 2026, added that negotiation to what the self-hosted runner's git configuration option enables, so it was switched on by this command:

```
claude self-hosted-runner --configure-git
```